**The Zoho Books plugin: purpose, billing tools and Anthropic's caution**

The Claude marketplace on claude.com carries a listing for a Zoho Books plugin. The listing describes the plugin in one line: "Connect MCP to Zoho Books for automated billing and finance workflows." Below that description it names the plugin's tools, the individual operations that the plugin offers. Each tool name pairs a verb, such as get, list, update or delete, with a kind of Zoho Books record.

Several of the listed tools deal with billing, spending and tax records. Invoices are covered by two of them, `get_invoice` and `list_invoices`. Expenses have a single tool, `get_expense`. For taxes the plugin provides `list_taxes` and `update_tax`, and for customer payments it provides `get_customer_payment` and `delete_customer_payment`.

The verbs are not the same from one record type to the next. Invoice and expense tools begin only with get or list. The tax pair includes an update verb, and the customer payment pair includes a delete verb, so the names in this group are not limited to retrieval.

A warning accompanies the tool list. The Zoho Books listing tells users: "Only use plugins from developers you trust." The reason it gives is that Anthropic does not control which tools developers make available. Anthropic also cannot verify that those tools will work as intended, or that they won't change.